A consultant runs Claude Code on Amazon Bedrock at a client's office and sees that messages between her two terminals sometimes get refused or paused. She wonders whether switching provider or laptop would fix that.

It would not. The limits of Claude Code cross-session messaging, the feature that lets Claude send text from one session to another, belong to the messaging channel itself: plain text only, a size cap, refusal of rapid bursts, loop throttling, and paused or cut-off reply chains. They apply wherever the feature runs.

Platform and provider gaps are a separate matter called availability. Messaging needs v2.1.224 or later on macOS, Linux and WSL 2, and v2.1.234 or later on native Windows. On Bedrock, same-machine messaging needs v2.1.248 or later, and Claude can't find cloud or other-machine sessions. She can type `/list-agents` to check; if it isn't recognized, the session lacks the feature.